# Design note: large inputs and long sessions in Claude Code 2.1.281

The Claude Code release of September 23, 2026 (version 2.1.281) contained several changes for sessions that carry a lot of content. They fall at three points in a session's life.

**At startup.** Claude Code shows a notice when CLAUDE.md instructions are large. The release made that notice also count instruction files together. A project whose instructions are spread over many mid-sized files, or pulled in through @-imports, was then caught as well.

**When the prompt overflows.** Recovery from a "Prompt is too long" error produces a summary of the session. In a session dominated by one very large first prompt, that prompt had been left out of the summary. Version 2.1.281 summarized it on its own instead.

**On resume.** Three improvements applied when a session was picked up again:

1. Long sessions that had read many files took less time to resume, and the restored file cache matched the files as they were read.
2. Very long sessions that had been compacted also resumed faster. The gain was most noticeable through the Agent SDK and Claude Desktop.
3. In auto mode, where a permission classifier reviews actions, resuming in a new process let the classifier reuse its earlier prompt cache instead of rewriting it.

The first two items concern the time needed to restore the session. The third concerns only auto mode, and it was reported for sessions resumed in a new process.